Access gating is a Claude Enterprise control that lets an admin determine which groups and custom roles can use products like Claude Code and Claude Cowork. It offers an alternative to an all-at-once switch for the whole organization. Anthropic's advice, from its August 2026 cost guide, is to start with one team, watch the results, and expand department by department.